A legal research assistant puts the user's question first, attaches a court filing afterward, and lets users mention pages however they like. The developer wants to tidy the request for better results from the Claude Messages API.

Two practices for PDF support apply. The PDF should come before the text, so the `document` content block leads and the `text` block follows. Prompts should also use logical page numbers, meaning the numbers that a PDF viewer shows. In Python, with `pdf_data` holding the base64-encoded filing, the message looks like this:

```python
{
    "role": "user",
    "content": [
        {
            "type": "document",
            "source": {
                "type": "base64",
                "media_type": "application/pdf",
                "data": pdf_data,
            },
        },
        {"type": "text", "text": "Summarize the argument on page 12."},
    ],
}
```

Here "page 12" is the page that the PDF viewer labels 12, which the app can ask its users to quote.